**Running the desktop app through your own cloud provider**

Lars administers IT for a logistics company that already buys its AI model usage through Amazon Bedrock. Staff are asking for Claude on their desktops, including the ability to hand it a goal and return to finished work. Lars wants that usage to run through the company's existing provider.

Claude on third-party platforms covers this case. It provides the full Claude Desktop experience, including Cowork, where Claude takes a goal on the desktop and completes the work. Model inference, meaning the running of the model to produce responses, goes through one of four routes: Google Cloud's Agent Platform, Amazon Bedrock, Microsoft Foundry, or a gateway that the organization operates. Lars would deploy Claude Desktop with inference through Amazon Bedrock. Claude Desktop also has a configuration changelog where he can see what's new.